Deciding what an agent sees, which tools it gets, what counts as success and how failure gets detected replaces writing code as the engineer's task once agents do the building, in the view of one Datadog executive. He compared this to a promotion "three levels up into the management chain," and noted that people who chose to be engineers had not signed up for it. The comparison came from Datadog's VP of engineering, Sesh Nalla, quoted on claude.com in July 2026.